AWS's guide to Claude Managed Agents is the starting point for using the beta on Amazon Bedrock. It contains the integration details and covers three pieces of preparation: your AWS account, your IAM roles, and the sandbox where an agent's built-in tools run. Finish those before setting up the SDK. The guide also links to a REST API reference, which is what to use when calling Claude Managed Agents on Amazon Bedrock with no SDK.

Guide: https://docs.aws.amazon.com/bedrock/latest/userguide/claude-managed-agents-bedrock.html